Owen, a freelance web developer, can message Claude from his team's chat app and watch it start working on his desktop. Claude's answers never come back to the chat, though, so he has to return to his desk to read them.

What he built is a one-way Claude Code channel, an MCP server that only pushes events into the session. That suits an alert forwarder. A chat bridge needs a two-way channel, which lets Claude send messages back. The mechanism is a reply tool: a standard MCP tool that the channel server exposes and Claude calls. Owen adds `tools: {}` to the capabilities in his `Server` constructor, registers handlers that describe the tool and perform the send, and writes an `instructions` string explaining when and how Claude should call it. Channels are in research preview, and Team and Enterprise organizations must explicitly enable them.